An amateur astronomy club lets an agent aim its telescope. The mount's driver takes a while to slew and holds the thread while it does, and the agent knows the action as a custom tool named `point_telescope`.

With the session tool runner of Claude Managed Agents in Python, two rules shape the function. It carries the same name as the agent's custom tool and is decorated with `beta_async_tool`, imported from `anthropic`. It also must not block, so the driver call goes through `asyncio.to_thread`.

```python
import asyncio

from anthropic import AsyncAnthropic, beta_async_tool

@beta_async_tool
async def point_telescope(target: str) -> str:  # named as on the agent
    return await asyncio.to_thread(slew_mount, target)  # slew_mount: the club's blocking code

client = AsyncAnthropic()
runner = client.beta.sessions.events.tool_runner(session.id, tools=[point_telescope], max_idle=None)
```

The same applies to `approve()`, the developer's function that decides on paused calls. If it waits for a club member to answer, that wait belongs in `asyncio.to_thread` too.